A developer using the Claude Agent SDK for TypeScript may see progress text for a backgrounded MCP tool call but none for a running subagent. The two cases follow separate rules. An MCP server's most recently reported progress is passed along regardless of configuration, whereas the model-written summary of a subagent's progress appears only after the application enables the `agentProgressSummaries` option. Both kinds of text arrive in the same place: the optional `summary` string on `task_progress` system messages, typed as `SDKTaskProgressMessage`.